Defining a custom property in HubSpot CRM means choosing from two lists. One holds `string`, `number`, `date`, `datetime`, `enumeration`, `bool` and `phone_number`, and the chosen value goes in `type`. The other holds `text`, `textarea`, `number`, `date`, `select`, `radio`, `checkbox`, `booleancheckbox`, `file`, `html`, `phonenumber` and `calculation_equation`, and the chosen value goes in `fieldType`. The spellings differ for phone numbers: `phone_number` has an underscore and `phonenumber` does not. Both lists come from the Properties API as documented by the `hubspot` plugin in Anthropic's `claude-tag-plugins` repository.